**Code review: the Sonnet decider in a decomposed claims agent (Python SDK, Messages API)**

This call ends `adjudicate_decomposed` in the Claude Cookbook's cost optimization guide (August 9, 2026). Before it runs, five Haiku subagents have appended their findings to `facts` and added their spend and request counts to `cost` and `turns`.

```python
r = client.messages.create(
    model=SONNET,
    max_tokens=2048,
    thinking={"type": "adaptive"},
    output_config={"effort": "medium"},
    system=RULE_CARD,
    tools=terminal_tools,
    messages=[
        {
            "role": "user",
            "content": f"Claim {claim['id']}: {claim['summary']}\n\nFindings:\n"
            + "\n".join(facts),
        }
    ],
)
verdict = next((TERMINAL[b.name] for b in r.content if b.type == "tool_use"), "NONE")
return verdict, cost + usage_cost(r.usage, SONNET), turns + 1
```

`SONNET`, `RULE_CARD`, `TERMINAL`, `terminal_tools` and `usage_cost` are defined by the notebook, not by the SDK.

**Context.** The request carries no underwriting manual. `RULE_CARD`, a condensed list of the manual's decision rules, is the whole system prompt, and the one user message combines the claim summary with the findings.

**Tools.** `terminal_tools` contains only the final actions, so the decider has no lookup tools to call.

**Should `tool_choice` be added?** No. The call enables adaptive thinking, and forcing a tool call with `tool_choice` suppresses the thinking pass. The code leaves the parameter unset and relies on the rule card's last line: "Take exactly one action via the tools provided."

**Parsing.** The verdict comes from the first content block whose type is `tool_use`, looked up by tool name in `TERMINAL`. When the response has no such block, the result is `"NONE"`.

**Accounting.** The return line adds the decider's cost to the subagents' accumulated `cost` and adds one request to `turns`. The reported cost per task therefore covers every call made for the claim, not just the final decision.